Admin or Owner access on a Team or Enterprise plan is what a person needs to view performance data for a connector published in the Claude connector directory. On Enterprise, Owners have the option of delegating that access with a custom role. The data appears on the Submissions page, in Claude's connector dashboard, a feature that Anthropic's June 8, 2026 changelog entry described as being in public beta.